# What a conversation store must keep when tools change over time

An application that persists Claude API conversations is often tempted to save only what users see. With the betas `inline-tools-2026-09-15` and `mcp-client-2026-09-15`, three less visible items also have to survive storage intact.

The first is the original `tools` array. Under `inline-tools-2026-09-15`, every request repeats it as first sent, and later changes are appended as `role: "system"` messages. A store that regenerates `tools` from the current tool catalog defeats this arrangement, whose purpose is that nothing already sent moves. On a model with preserved thinking, where a `thinking` block is checked against the conversation preceding it, that stability keeps earlier reasoning valid.

The second is each tool-definition message, word for word. It belongs to the history permanently, including after a later message replaces or withdraws the tool, and altering or dropping it counts as an edit.

The third is the run of `mcp_tool_listing` blocks. Under `mcp-client-2026-09-15`, a response begins with one per MCP server whose tool list the API fetched. Display code looking at `content[0]` skips them, but storage must not. An assistant message returned as it came lets later requests reuse the list without querying the server again.

Two of these items also determine headers:

| Found in stored history | Header duty |
|---|---|
| A definition whose dated tool `type` needs a beta header | Send that header on every later request of the conversation, even once the tool is replaced or withdrawn |
| An `mcp_tool_listing` block | Send `mcp-client-2026-09-15` on every request that carries the block |

Headers should therefore be derived from the full stored history and not from the tools active at the moment.